A developer ships a desktop tool that talks to some MCP servers over HTTP and launches others locally. His "stop watching" button closes the connection, which works for the remote servers but has no equivalent for the local ones.

The MCP Events extension (SEP-3415, Final, created 2026-10-05) cancels an `events/stream` differently per transport.

On Streamable HTTP, the request is a POST that returns an SSE response stream. The client cancels by aborting the request stream: a TCP close on HTTP/1.1, or `RST_STREAM` on HTTP/2. No explicit cancellation message is needed.

On stdio, the request is written to stdin and events arrive as JSON-RPC notifications on stdout. With no connection to close, the client sends `notifications/cancelled` with the request's `id`. For a stream opened with `"id": 1`:

```json
{"jsonrpc":"2.0","method":"notifications/cancelled","params":{"requestId":1}}
```